Missing enrollment dates led the AI in a Claude Academy data analysis example to try inferring them. The person running the test, a program director named Rio, did not want inferred dates, so he flagged the output to be cross-referenced afterward. His request had been, "Can you also look at this based on when participants enrolled?" The takeaway he recorded, in this Claude 101 lesson, was that enrollment dates must be present in the data for the AI to do cohort analysis.